A team that wants to start memory-reorganizing jobs faster than its limits allow should contact support at https://support.claude.com and request higher ones. Until then, the default rate limits govern how often these jobs can be created during the research preview. The jobs in question are dreams, the Claude Managed Agents feature in which Claude merges duplicates, replaces stale entries and surfaces new insights in a fresh memory store.